**A claim ticket for records**

Tomás runs a bike repair shop, where every bike gets a numbered tag and the owner keeps the matching stub. He wants the same arrangement in the MCP (Model Context Protocol) server he is writing, so that Claude can open a repair job and later add parts to that job.

The MCP specification has a name for this stub: a handle. A handle is an ID that an MCP server gives Claude when a tool creates a record, such as an event or a cart. Claude hands the ID back in later tool calls, and the server uses it to find the record, much as a coat check attendant uses a ticket to find a coat.

Because the current version of MCP has no sessions, the handle is how Tomás's server keeps state. The job-opening tool returns the ID, and the parts tool accepts it.